The portfolio analysis workflow is the second use case in the Claude Cookbook notebook "Claude Skills for financial applications". It runs in two steps. First, Claude uses `xlsx`, Anthropic's Excel skill, to build a portfolio analytics workbook that serves as the foundation for the investment recommendations. Second, Claude uses `pptx`, Anthropic's PowerPoint skill, to build an investment committee presentation that distills the findings into a concise, visual format for decision-makers.